**Narrowing a report on the server**

Ingrid's internal tool downloads Claude activity for an entire engineering company and then discards everyone outside two teams. She would prefer to request only the rows she needs.

The Claude API's List User Activity endpoint (Claude Enterprise plan, `read:analytics` scope) accepts `filter[]` entries written as `dimension:value`. Three dimensions are supported: `project_id` for a chat project, `rbac_group_id` for an RBAC group, and `user_id` for a member. Any other dimension returns 400.

Repeating the parameter within one dimension means OR, so this request covers both teams:

```
GET /v1/organizations/analytics/users?filter[]=rbac_group_id:{id1}&filter[]=rbac_group_id:{id2}
```

Entries across different dimensions combine with AND, so adding a `user_id` entry narrows the result further. A request holds at most 100 entries, and `project_id` cannot be combined with `rbac_group_id` or with `group_by[]`.